**Q: My tool ran and I have its output. How do I get that back to Claude so it writes a readable answer for the user?**

Make a second `client.messages.create` call with the original question, Claude's first response, and a user message holding a `tool_result` block. Its `tool_use_id` matches the `id` of Claude's `tool_use` block (the tool request). The Claude Cookbook recipe "Using a calculator tool with Claude" (April 3, 2024; Python SDK, model set to `claude-opus-4-1`) passes these messages, along with `tools` again:

```python
messages=[
    {"role": "user", "content": user_message},
    {"role": "assistant", "content": message.content},
    {
        "role": "user",
        "content": [
            {
                "type": "tool_result",
                "tool_use_id": tool_use.id,
                "content": tool_result,
            }
        ],
    },
],
```

Claude's second response was a single text block: "So 15910385 divided by 193053 equals 82.41459599177428."